Finding out who is sharing a screen right now, in an app that uses the Zoom Meeting SDK on Windows, means asking the share controller for a list of user IDs. That list comes back as an `IList<unsigned int>*`. Its `GetCount()` method says how many users are sharing, and `GetItem(index)` returns one ID, so `GetItem(0)` gives the first.

```cpp
IList<unsigned int>* sharingUsers = g_shareController->GetViewableSharingUserList();
```

The call that produces the list is `GetViewableSharingUserList()` on `IMeetingShareController`, as used in the screen share capture example of the partner-built Zoom plugin in Anthropic's knowledge-work-plugins repository.